"It is the same model family, so the upgrade should be a one-line change," a freelance developer tells her client. Her recipe-book generator runs on `claude-haiku-4-5`, and whenever a chapter is truncated it resends the partial text as the last message, in Claude's own voice. She plans to move it to Claude Haiku 5.5.

That part of the code will break. Ending a Claude API request with an assistant message is called assistant-message prefill. The legacy Claude Haiku 4.5 accepts it, but Claude Haiku 5.5 does not and returns a 400 error, as do Claude Opus 5.5, Claude Sonnet 5.5 and Claude Fable 5.1.

For Claude Haiku 5.5 she should first set a larger `max_tokens`, the limit on one response, because current models accept up to 128K output tokens. If a chapter is still truncated, the request should end with a user turn:

```python
{"role": "user", "content": "Continue exactly where you left off."}
```